**Decision guide: which Definely tool name matches the question?**

Definely is a contract review plugin for legal teams in the Claude marketplace. This guide matches common review questions to the tools that the plugin lists, using the tool names as the indication of purpose.

*Does a document need to be uploaded or prepared?* Two tools carry the product's name as a prefix and cover this step: `definely_upload_document` and `definely_prepare_document`.

*Is the question about the contract's terms?* For terms that the agreement defines, the matching tool is `get_list_of_defined_terms`. Terms without a definition have two tools, `get_list_of_undefined_terms` and `find_undefined_terms_in_this_text`.

*Is the question about problems in the draft?* Scope decides the choice. The tool `get_proof_issues_in_this_section` is named for one section, and `get_proof_summary_for_document` is named for the document as a whole. A third tool, `get_issues_list`, completes the proofing and issues group.

*Is the aim to search the vault?* "Vault" is the word that five tool names use for the place being searched, and the choice depends on what is sought:

- Precedent: `find_precedent_in_vault` or `find_similar_precedent_in_vault`.
- A document whose name is known: `find_document_in_vault_by_name`.
- Items: `find_items_by_name_in_vault` for a search by name, or `find_similar_items_in_vault` for a search by similarity.